**Tool drift between consecutive requests**

Tool drift is a difference in `tools` between request 1 and request 2 of the same Claude API conversation. Preserved thinking, on models such as Claude Fable 5.2 and Sonnet 5.5+, records the tool set in each `thinking` block's `signature`, so `tools` should stay the same. Two sources need checking. One is a list built from live state: connected MCP servers, plugins, permissions or a feature flag. The other is a description or schema rendered with anything dynamic. The order of tools in the array is ignored.